No header bookkeeping appears in the Python code below, even though listing dreams (research preview memory-curation jobs in Claude Managed Agents) requires a beta header:

```python
for listed_dream in client.beta.dreams.list(limit=20):
    print(listed_dream.id, listed_dream.status)
```

The request still goes out with `dreaming-2026-04-21`. A session call from the same client would carry `managed-agents-2026-04-01`, and a memory store call would carry `agent-memory-2026-07-22`. Matching each call to its proper header is handled by the Claude SDK.